**Decision guide: automation or a weekly export**

When an owner wants data out of a business tool, Claude works from the build-connector skill in Anthropic's Small Business plugin. These questions cover how the skill weighs an automated route against a manual one.

**Can the owner fix it when it breaks?** The skill assumes the owner cannot debug anything. It therefore lists "choosing clever over boring" as a gotcha, one of its named failure modes, and judges a clever integration that breaks in November to be worse than a dull one that never does.

**Does the automation drive the tool's web pages?** Building such a screen-level workaround because it is more automatic than a weekly export is the skill's bad pattern. Its good example explains the weakness and proposes an export:

```
I could automate this by driving their web interface, but it'd break any time
they change the page and you'd get no warning.

Can you export the CSV once a week instead? Less clever, still working next
year.
```

**Is it acceptable to suggest a manual step?** Yes. The skill says that recommending the manual step is often the right call, and that owners respect being told which is which.

**Will the data come from a scheduled export?** Then Claude checks how old the file is, and tells the owner when its age exceeds the expected interval.

**Will the connection run through Zapier?** Claude raises cost before building, since staying silent about it is a listed mistake. The skill's model message gives the estimated number of tasks per day at the owner's volume and names the Zapier price tier which that number falls into.